At a property management company, an agent helps tenants by asking the company's Go backend to unlock doors, book repair visits and issue rent credits. The first version of the backend executed each request the moment it appeared in the session's events, including requests that were meant to wait for approval.

Claude Managed Agents (beta) delivers each such request as an `agent.custom_tool_use` event, a call to a custom tool that the application's own code runs. The event carries an `evaluated_permission` value, and a Go client that answers calls by hand must read it before doing anything else:

- When it is `ask`, the call has to be confirmed first. The tool runs only after that confirmation.
- When it is `deny`, the tool is never run, and no result is sent for the call either.

The backend's door-unlocking code therefore sits behind this check, and so does the code that sends results.